**Q: When Anthropic ran its first automated search on the retail benchmark, what was it allowed to touch? I'd worry it tweaked the grader to look good.**

The grader was off limits. In Anthropic's first `hillclimb` search on tau2-bench retail (`hillclimb` is a command of the Claude API skill), the approved plan left five things unchanged: the user simulator, the grader, caching, temperature, and the tasks. Only effort, model, and prompt were varied. The size of a run was also stated before approval. The last of the command's four questions opened with this line:

```
One pass over the full set is 114 cases x 1 rep on claude-opus-5, roughly 22 minutes.
```

That describes one repetition of all 114 retail tasks on Claude Opus 5, the search's starting model.